Half of what a marketing consultant needs for a client review is on the open web and in her Google Workspace. The other half sits in Asana, and she asks whether an AI investigation can look there too.

Claude's Research capability, in which Claude investigates sources and delivers a report, launched with support for web search and Google Workspace. Anthropic expanded its data access on May 1, 2025, when it introduced Integrations, a way to connect apps and tools to Claude. With Integrations, Claude can also search any application that the user connects. The condition is the connection itself: she has to link the app first. Asana was among the 10 services available at launch, so after connecting it she can toggle on the Research button and have it searched along with her other sources.